**Human review in Agent Skill evaluation**

Human review is the step in evaluating an Agent Skill where a person looks at each test case's actual outputs alongside the grades. It is needed because assertion grading and pattern analysis only check what you thought to write assertions for, assertions being verifiable pass/fail statements about the output. A reviewer brings a fresh perspective and catches issues nobody anticipated, outputs that are technically correct but miss the point, and problems that are hard to express as pass/fail checks.